**`reason`, `systemMessage` and `continue` on `ElicitationResult`**

The JSON fields `reason`, `systemMessage` and `continue` have no effect in the output of a Claude Code `ElicitationResult` hook, the hook that runs after a user responds to an MCP server's request for input. Claude Code discards all three regardless of whether the `action` is `accept`, `decline` or `cancel`. A blocking output needs only this:

```json
{"hookSpecificOutput": {"hookEventName": "ElicitationResult", "action": "decline"}}
```